**Q: Our bank's pitch template has a very particular look. My understanding is that the pitch-deck skill in Anthropic's Pitch Agent is told to pay attention to a template's existing style. Is that right?**

That's right. The skill's Content Mapping Reference, in the `anthropics/financial-services` repository, states that "Each template has its own style" and makes noting those conventions the second step of template analysis. It tells Claude to observe five things. The color scheme comes first: which colors appear in headers, backgrounds and accents. Next are the font choices, meaning the fonts and sizes already set. Box styling covers whether content boxes have sidebars, borders or shading. Bullet styles are the bullet symbols the template uses. Finally, alignment patterns describe how parallel sections line up with one another. All of this is noted before the template is populated.